A coffee roaster cancelled its leaked credential and installed a fresh one three minutes ago, yet some questions to Claude about green-bean stock still come back as errors. The developer is tempted to redo everything.

On a Claude Enterprise MCP tunnel, such failures are possible after a leaked connect token is revoked. The token's holder can keep taking requests over connections that were already open, and those requests can fail. The connections end within about 5 minutes, or within 1 hour during an outage of Anthropic's token check.

Meanwhile, the developer can confirm that the roaster's own Docker Compose install connected with the new token, running this in the deployment directory:

```bash
docker compose logs tunnel-client
```

The log should show `relay authenticated` and no `at capacity` line. If it doesn't, the cause is found among the tunnel client errors.